**Decision Guide: Requests, Responses and Invitations in the Zoom Video SDK for Web**

Three events in the Zoom Video SDK for Web deal with asking and answering. The choice among them depends on what the application has to react to, and the details below come from the events reference in the Zoom plugin for Claude.

**If the application must react when someone asks to control a camera,** listen for `far-end-camera-request-control`. Every payload includes `userId`, a number, and `displayName`, a string. The payload may also include `currentControllingUserId` (number) and `currentControllingDisplayName` (string), and because both are optional the handler should allow for their absence.

**If the application needs the outcome of a camera control request,** listen for `far-end-camera-response-control`. The boolean `isApproved` carries the verdict, alongside the numeric `userId` and the string `displayName`. An optional `reason` field has the type `FarEndCameraControlDeclinedReason`.

```typescript
client.on('far-end-camera-response-control', (payload: {
  userId: number;
  displayName: string;
  isApproved: boolean;
  reason?: FarEndCameraControlDeclinedReason;
}) => {});
```

**If the application must react when the user is invited into a subsession,** listen for `subsession-invite-to-join`. This payload describes the subsession with the strings `subsessionId` and `subsessionName`, and neither is marked optional.

```typescript
client.on('subsession-invite-to-join', (payload: {
  subsessionId: string;
  subsessionName: string;
}) => {});
```

The identifier types differ across these events. Both camera events use a number for `userId`, while the subsession invitation uses a string for `subsessionId` and has no user field at all.